`"warmup"` is an example placeholder for the user message in a Claude prompt cache pre-warm request, the Messages API call with `max_tokens: 0` that fills the cache ahead of real traffic. The word has no special meaning. Any string works as long as it has non-whitespace content. The text is read into the model, but no answer to it is produced.

```python
messages=[{"role": "user", "content": "warmup"}]
```